# Decision guide: plan mode or `acceptEdits` in Claude Code?

Both are Claude Code permission modes, the setting that decides what Claude may do before asking you. They differ in when you look at the work.

**Pick plan mode to see a proposal before work begins.** Claude researches first: it reads files, explores with shell commands, and writes up a plan. Edits made through Claude's file tools are usually blocked until you approve either the edit or the plan. Plan mode doesn't guarantee an untouched directory, though, since a shell command that runs while Claude is planning can modify your files.

```bash
claude --permission-mode plan
```

Mid-session, `Shift+Tab` or a `/plan` prefix on one prompt also enters plan mode, except in sessions where `/plan` opens a sidebar.

**Pick `acceptEdits` to review once the edits exist.** This fits when you would rather read the changes in your editor or run `git diff` afterwards than confirm every edit as it comes. On your computer, Claude then edits files in the working directory without prompting.

```bash
claude --permission-mode acceptEdits
```

If the session is already in Manual mode, pressing `Shift+Tab` a single time switches to `acceptEdits`.

| Your situation | Mode |
| :- | :- |
| You're exploring a codebase before changing it | `plan` |
| You want to approve an approach before Claude starts editing | `plan` |
| You're iterating on code and will check the diff afterwards | `acceptEdits` |